The founder of a two-person app studio finds that test scores tell her little about what building with a new AI model will be like, and she wants a routine that covers both. Lovable used two tracks when it tested Claude Opus 4.6 in early access, according to Anthropic's February 9, 2026 article. For the structured picture, the team ran design benchmarks and complex task evals. Alongside these, engineers booked time for what Lovable calls "vibe checks," in which they build apps with the new model to feel where it is stronger and where it breaks. Engineering lead Alexandre Pesant said, "It's always a bit of a race to discover the new rough edges."